To record token counts for each grading pass in Claude Managed Agents (beta), read them from the event that closes the evaluation of an outcome (a rubric-scored task). Input, output, cache creation and cache read tokens each have their own field. This Python function reads all four from the event as a parsed JSON dict:

```python
def token_counts(event):
    usage = event["usage"]
    return (
        usage["input_tokens"],
        usage["output_tokens"],
        usage["cache_creation_input_tokens"],
        usage["cache_read_input_tokens"],
    )
```

The four counts make up the `usage` object on `span.outcome_evaluation_end`.